Permission comes first when calling the Zoom Probe SDK, then the device request, then audio or video diagnosis, then the call that takes a stats listener, and finally the stop and cleanup calls on exit.

```text
requestMediaDevicePermission()
requestMediaDevices()
diagnoseAudio(...) / diagnoseVideo(...)
startToDiagnose(jsUrl, wasmUrl, config, statsListener)
stopToDiagnose* and cleanup()
```

That sequence is what the Probe SDK 5-Minute Preflight Runbook, in the Zoom plugin of Anthropic's knowledge-work-plugins repository, asks developers to check under the heading "Confirm Lifecycle Order".